Once a week, the maintainer of a crossword-clue generator opens the AWS console and scrolls around to see whether a new Claude model has arrived on Amazon Bedrock. A few lines of Python with Boto3, an AWS SDK, do the same check:

```python
import boto3

bedrock = boto3.client(service_name="bedrock")
response = bedrock.list_foundation_models(byProvider="anthropic")

for summary in response["modelSummaries"]:
    print(summary["modelId"])
```

Each printed line is the base model ID of a Claude model available through Bedrock, such as `anthropic.claude-opus-5`. A base ID has no routing prefix like `global` or `us`, and in most AWS regions a request that passes it bare fails with HTTP 400. The prefixed identifiers, called inference profile IDs, come from a different command: `aws bedrock list-inference-profiles --region us-west-2`, with the region changed to match. The Boto3 script shows which models exist, and the CLI command shows the IDs to call them with.